The `clear_tool_uses_20250919` strategy, known as tool result clearing, affects prompt caching on the Claude API. Whenever it removes content from the conversation, cached prompt prefixes are invalidated, and the request incurs cache write costs. That expense comes back with every clearing event. Requests that follow a clearing, however, can reuse the prefix that was newly cached. The strategy belongs to context editing, which is in beta and uses the `context-management-2025-06-27` header.